**Q: If I run /alts-brief twice for the same client, will it just write over the first brief?**

No. The /alts-brief skill, part of Anthropic's Claude for Financial Advisors plugin (GitHub repository anthropics/claude-for-financial-advisors), instructs Claude to write the alternative-investments brief to a markdown file first. When the file it is about to write already sits in the working folder, Claude is told to ask the advisor whether to replace it before writing, and never to overwrite it without the advisor's say-so.

The skill also limits what goes into that file. Because the brief carries client data, it should hold what this particular review needs and nothing more.